**If I never see a `settings_not_in_effect` warning, all my settings are valid and loaded, right?**

That conclusion isn't safe. The warning does not appear for every invalid value, so its absence doesn't prove your configuration is clean. It also requires TypeScript Agent SDK v0.3.330 or later.

When it does arrive, it is an `SDKInformationalMessage` (`type: "system"`, `subtype: "informational"`) at the `"warning"` level, with `tag` equal to `settings_not_in_effect`. It means some settings didn't load or were skipped. Those settings may have come from your app or from a user, project or local file. The message's `content` field gives the steps to take, so show that text and follow it.